**For tool-use clearing, how do I set when it kicks in and how much survives?**

Two optional settings on the `clear_tool_uses_20250919` edit cover this. The edit goes in the `edits` array of `context_management` in the beta Messages API (`POST /v1/messages`).

`trigger` is the condition that fires it. Its type is either `input_tokens`, whose `value` must be at least 1, or `tool_uses`. `keep` has `type: "tool_uses"` and a `value` giving the number of tool uses to retain in the conversation.

```json
{
  "context_management": {
    "edits": [{
      "type": "clear_tool_uses_20250919",
      "trigger": {"type": "input_tokens", "value": 50000},
      "keep": {"type": "tool_uses", "value": 5}
    }]
  }
}
```

The numbers here are examples. To trigger on tool uses instead, send `{"type": "tool_uses", "value": 10}`.